**Q: Need concrete numbers: output limit for Claude Opus 5.6, coding agent versus everything else?**

For agentic coding, set `max_tokens` to 128,000, which is the maximum that Claude Opus 5.6 allows. For other kinds of work running at `xhigh` or `max` effort, begin with 64,000. The values are large because adaptive thinking is always on in this model and thinking counts toward `max_tokens`, even when its content isn't returned. With limits of that size, stream the response. Java and PHP developers will find the field as `maxTokens`, and C# and Go developers as `MaxTokens`.